Tomás administers developer tools for a game studio. After he tightened the list of models his team may use, three programmers reported that `/model default` in Claude Code no longer worked. Their error began "Can't switch to the default model" and continued with `your organization allows only the models listed in "availableModels"`.

That wording traces back to two managed settings working together. `availableModels` is an allowlist of permitted models, and `availableModelsMatch` is set to `"exact"`. With that combination, the allowlist leaves out the model that the Default option resolves to, so Claude Code refuses the switch and each session keeps the model it was on.

The programmers can get moving by running `/model` and choosing an allowed model by name. The lasting fix needs an administrator, which in this case is Tomás: he updates the managed setting that the message names, `availableModels`.